Props, variants, examples and anti-patterns are the four things covered in a complete per-component spec that Claude can receive about an organization's design system. Alongside those specs comes a full list of the system's UI components, including where each is imported from and the context in which it is used. Both are provided by Tseha (Tseha.io), whose Claude marketplace listing groups them under the heading "Components."